**Glossary for building a text editor tool backend on the Claude API**

These terms come up when an application executes the `view`, `str_replace`, `create` and `insert` commands of Claude's text editor tool. The tool is named `str_replace_based_edit_tool`, has the type `text_editor_20250728` for Claude 4 and later models, and runs client-side in the developer's own environment.

**Exact match.** The rule behind `str_replace`, the command that swaps `old_str` for `new_str`. The old text has to match the file exactly. The application is expected to confirm that it occurs once and only once, or else to answer with a suitable error message.

**Error result.** The single format used for any failed call. It is a message with `"role": "user"`, and its `content` contains a block of `"type": "tool_result"`. That block repeats the call's `tool_use_id`, puts the error text in its own `content` field and sets `"is_error": true`.

**Backup directory.** The place where the application stores a copy of a file before Claude may edit it. The developer builds this system, and it matters most for important or production code. The directory should sit outside every directory that Claude can edit.

**`errors="replace"`.** An argument to Python's `open` for the write step of a replacement:

```python
with open(file_path, "w", encoding="utf-8", errors="replace") as f:
    f.write(new_content)
```

It writes `?` in place of invalid Unicode. An error raised at that point would otherwise leave the file empty.

**Verification.** The step that follows an edit: running tests, or checking in some other way that the code still does what it should. Parsing a Python file with `ast.parse` is a simple version that catches syntax errors.